Heading home for the weekend, a research engineer at an optimization lab wants a proof attempt to run with nobody at the keyboard. Anthropic's math-proof plugin for Claude Code supports this when the problem is saved in a file:

```
claude -p "/math-proof:siege problem.md" --model claude-opus-5-5 --effort high \
  --dangerously-skip-permissions
```

The `solo` skill runs the same way. The plugin's README attaches a caution. In `siege`, the multi-agent skill, the judge sub-agent runs model-written Python through Claude Code's shell tool on the user's machine. For that reason, `--dangerously-skip-permissions` should be used only in a disposable container or VM, as a non-root user. If the engineer has no such environment, the README's alternative is to approve the judge's commands by hand.